**`exclude_deleted_users` in Get Cost By Dimension**

`exclude_deleted_users` is an optional boolean, false by default, on the Claude API's beta endpoint `GET /v1/organizations/analytics/cost`. When true, it omits rows whose `actor` is a `user_actor` with `deleted: true`. It requires `group_by[]=actor`. Rows for other actor types, and rows with a null `actor`, are always kept. A page may contain fewer than `limit` rows, so use `has_more` and `next_page` to paginate.

```
GET /v1/organizations/analytics/cost?starting_at=2026-03-01T00:00:00Z&group_by[]=actor&exclude_deleted_users=true
```